A developer behind a recipe-planning app keeps its Anthropic setup in Terraform. Some days she applies changes from her laptop, and other days a nightly build job applies them. She has pasted the same secret into both places and wonders whether each deserves its own kind of sign-in.

On the Claude API, the Anthropic Terraform provider has a recommended credential for each case. Pipelines and other automation should use Workload Identity Federation, in which the job presents its own identity token and acts as a service account under a federation rule. A person running Terraform at a terminal should use a profile created with the `ant` command-line tool:

```bash
ant auth login
```

Her nightly job therefore moves to federation, and her laptop uses the login profile. Before setting up either, she checks which scope her resources need, since that decides which credential works.